**Why execution stops at the first failed desktop action**

Suppose Claude asks, in one turn, to click a text field and then type into it. The typing was planned with the expectation that the click would work, so it should not run if the click fails. The rule for the Claude API's computer use tool follows from that dependency: execute the requested actions sequentially and halt execution at the first failure. Several computer actions delivered together in a single turn are called a batch action, which `computer_toolset_20260801` often produces.